**Fewer approval prompts for a newsletter builder**

Editors at a small magazine are tired of a home-made gate that asks them to approve every action of their newsletter agent, harmless file searches included. They only care about shell commands. Claude Managed Agents (beta) sets this behavior tool by tool.

In the built-in toolset `agent_toolset_20260401`, each entry of the `configs` array can carry a `permission_policy`. The policy decides among three treatments of that tool's calls: they run without confirmation, they require confirmation, or they go to the server, which evaluates each call. The magazine could have the `bash` entry require confirmation while the `grep` and `glob` entries run without it.

The field's spelling depends on the SDK. The magazine's PHP code writes `permissionPolicy`, as Java does, while C# and Go use `PermissionPolicy`.